**Q: Every span our OpenTelemetry collector gets from Claude for Excel says version 1.0.0. Has the add-in never been updated?**

That value says nothing about updates. The Claude for M365 add-in (Claude for Excel, PowerPoint, Word, and Outlook) sets three resource attributes on every span and log record it sends to a custom OpenTelemetry collector, and two of them are constants:

- `service.name` is always `office-agent`.
- `service.version` is always `1.0.0`.
- `git.sha` is the build commit.

To tell which add-in build produced a span, read `git.sha`. Custom collectors are available to Claude Enterprise organizations and to direct-provider deployments on Amazon Bedrock, Google Cloud Vertex AI, Microsoft Foundry, or an LLM gateway.